To demonstrate converting a written content policy into rules that a program can enforce, a recipe needs a policy to work from. Anthropic's claude-cookbooks repository on GitHub supplies one for product listings in its content moderation recipe: a third-party listing policy for a fictional marketplace named Northwind Marketplace. This example data is stored at `capabilities/content_moderation/data/product_listings/policies.md`.